**`cwd`, `kind`, `startedAt`, `id` and `state` in `claude agents --json`**

Claude Code's `claude agents --json` prints one entry per session. Three fields are always present:

- `cwd`: the working directory
- `kind`: `interactive` or `background`
- `startedAt`: the start time in Unix milliseconds

Background sessions, the kind listed in agent view (research preview), carry two more:

- `id`: the short ID accepted by `claude attach`, `claude logs` and `claude stop`
- `state`: `working`, `blocked`, `done`, `failed` or `stopped`